**Before our committee relies on Community Funding NZ, we'd like to know who is behind it. Who are they, and where are they based?**

Community Funding NZ is made by All Too Human. On the plugin's Claude marketplace listing, All Too Human describes itself as a small technology company in Motueka, Te Tauihu, that builds tools for iwi, community groups and local businesses. By its own account, the company also reviews the plugin's data on New Zealand community grant funders, which its own crawler keeps fresh.